When an artifact is missing from the artifact list in a Claude data export, two exclusions may explain it. Deleted artifacts are left off the list. So are artifacts created in a chat before September 16, 2026, which are called legacy artifacts. For that older group, the chat itself usually holds the artifact's text.